`endChat` and `endVideo` appear in the final step of the Zoom Contact Center lifecycle described by the `build-zoom-contact-center-app` skill, which is part of the partner-built Zoom plugin for Claude. In that seventh step the integration ends its flow and releases resources. Besides `endChat` or `endVideo`, the skill lists `logout`/`logoff` and uninitialize/release as part of the teardown.